Working well with AI is a practical skill, and both the owner of a small business and the people on its staff can build it. Claude Academy teaches these AI collaboration skills through the 4D Framework (Delegation, Description, Discernment, Diligence). The resource to open for that training is titled "AI Fluency for small businesses", and it appears in the collection "Claude for small business".